`false` is the default of `include_inherited`, the query parameter on Claude Tag API `GET` requests for Slack channels and workspaces (beta, Claude Enterprise organizations only). With that value, `settings` holds what the channel or workspace stores itself, and each setting that it doesn't store is `null`. Responses to a setup or an update hold stored values in every case. The parameter causes a `400` when its value isn't a boolean or when it accompanies a setup or an update.